Building an admin form for a karaoke-bar chain, a developer labels one input "token" and assumes that the word in front of it gets added later. Staff also tend to copy tokens with a stray space at the end.

Both points matter for a `bearer` credential in the Claude Tag API, which is in beta and available to Claude Enterprise organizations only. Each entry in `headers` has a secret `value` that is the header's whole value, scheme included. For the `Authorization` header, the form must therefore build the full text:

```json
{"name": "Authorization", "value": "Bearer YOUR_TOKEN"}
```

The `value` can't start or end with a space, so the form should trim the input before sending. If the API refuses the field, no credential is stored in the Bundle.